**From a webhook delivery to a Modal Sandbox**

Turning a queued managed-agent session into a running Modal Sandbox starts with Anthropic's `session.status_run_started` event. The receiver checks that the delivery is genuine with `client.beta.webhooks.unwrap()`. Next, it empties the self-hosted environment's work queue, where sessions wait to be claimed:

```python
client.beta.environments.work.poller(drain=True, auto_stop=False)
```

Every session claimed this way gets a Modal Sandbox of its own. In the Modal demo of Anthropic's `anthropics/claude-quickstarts` repository, the file that carries out this sequence is the Modal app `modal_sandbox_webhook.py`.